A game studio's localization tool runs one agent, and the developer has started writing a custom job queue so that it can pass translation, terminology checks and reviews to helpers. Claude Managed Agents (beta) already offers this through multiagent orchestration.

The agent that a session runs has two ways to hand off work. With subagents, it delegates tasks itself and reads what each subagent reports, which suits asking a terminology specialist about a character name. With dynamic workflows, it writes a workflow, a program that runs many agents in the background and combines their results, which suits checking every dialogue file. Separately, the agent can keep a task and consult an advisor model for guidance while doing it.

All three can be used together when the agent's `multiagent` block has the type `multiagent_20261001`. That type and advisor models are not available on Amazon Bedrock.